The RingCentral Chat integration, which connects Claude to RingCentral Team Chat, is currently in Beta. Its Claude marketplace listing says that features are being actively refined and user feedback is being gathered during this phase. The listing also adds a caution: "As a Beta connector, functionality and server features may evolve based on community and user feedback."